**Symlinks and `..` segments in browser upload paths**

A path like `/home/user/uploads/../other.txt` begins inside an upload folder and ends outside it, and a symlink can do the same. This matters for Claude's browser use tool because upload paths are composed while untrusted web content is being read, so a malicious page could aim an unrestricted executor at any readable file and send it to a site it controls. Resolve each path fully, then reject whatever falls outside a dedicated, allowlisted directory of task files. Only with that in place should `file_upload` be enabled on `browser_toolset_20260801`.